**What's `inference.model_fallback` for, and when would I turn it off?**

On a self-hosted Claude Managed Agents server, you turn it off to get past a gateway that can't accept server-side fallback. The situation arises when you name a model gateway in `ANTHROPIC_BASE_URL`: such a gateway might reject the server-side fallback field or header. If every turn fails for that reason, set the value to `false` in the server's settings file:

```yaml
inference:
  model_fallback: false
```

Restart your servers so that the change applies. Confirm first that the gateway is rejecting the fallback field or header, since that is the failure this setting fixes.